**`joinSession`, `onSessionJoined` and `onSessionClosed`**

`uitoolkit.joinSession(container, config)` is the Zoom Video SDK UI Toolkit call that joins a session and renders the video interface into the given container element. Two companion methods register callbacks: `onSessionJoined()` for joining and `onSessionClosed()` for closing. In the React example of the Zoom plugin for Claude, `uitoolkit` is the package's default export and the container comes from a ref:

```typescript
uitoolkit.joinSession(containerRef.current, config);

uitoolkit.onSessionJoined(() => console.log('Joined'));
uitoolkit.onSessionClosed(() => console.log('Closed'));
```